Linked billing (beta) can run alongside customer-supplied API keys, so a platform building on Claude can move customers over at its own pace. The move for one customer has three steps. First, the platform keeps using the customer's API key until it has stored the connection ID, which is what it holds once the customer links a Claude Console organization through OAuth. Second, it marks that customer's requests as customer-paid. Third, it deletes the stored API key and tells the customer it has done so.